# Worked example: saved API keys on Linux and macOS in Claude Desktop on 3P

Three users of Claude Desktop on third-party (3P) saved an API key in the in-app configuration window. Two of them later see **Claude can’t read your saved key**. While that banner shows, no session starts and the connectors in the same saved configuration are neither listed nor started, although the saved file is unchanged.

**Priya, on Linux with GNOME Keyring.** Her app starts at login before the keyring does. A restart once the keyring is available would have been enough, but she enters the key again right away. With secure storage unavailable, the app saves the key unencrypted and uses it after a restart. At the next launch where secure storage is available, the app encrypts the key, so a later launch ahead of the keyring shows the banner again. If she moves to a KDE session, the remedy changes: a key saved under GNOME Keyring can't be decrypted there (nor the reverse), so she enters it again and restarts.

**Tom, on macOS.** He dismissed the keychain prompt at launch. He restarts the app and enters his password or clicks **Allow** if macOS asks. Only if the banner stays does he enter the key again. Had his login keychain been reset, or the Claude Safe Storage item been removed from the keychain, he would need to enter the key again and then restart.

**Lena, on Linux without GNOME Keyring or KWallet.** Her device has no secure storage that the app can use. Her key stays unencrypted, and the configuration window shows **This key is saved unencrypted on this computer.** under the key.